How should a small public library's catalog assistant apply the one-line corrections Claude proposes to shelf-list files? The developer wants a single function that either edits one spot or explains why it refused.

Claude makes such corrections with the `str_replace` command of the text editor tool (`str_replace_based_edit_tool`), which the application executes itself. This Python helper reads the file as UTF-8 and counts occurrences before touching anything:

```python
def safe_replace(file_path, old_text, new_text):
    with open(file_path, "r", encoding="utf-8") as f:
        content = f.read()

    count = content.count(old_text)
    if count == 0:
        return "Error: No match found"
    elif count > 1:
        return f"Error: Found {count} matches"
    else:
        new_content = content.replace(old_text, new_text)
        with open(file_path, "w", encoding="utf-8", errors="replace") as f:
            f.write(new_content)
        return "Successfully replaced text"
```

Zero matches and several matches each return an error string and leave the shelf list unchanged. One match is replaced, saved and reported as "Successfully replaced text". The command's `old_str` and `new_str` become `old_text` and `new_text`.